`*.claudemcpcontent.com` is where the sandbox origin for MCP App widgets in Claude lives. Claude serves all widget iframes from a single connector from the same origin there, and the iframe sandbox includes `allow-same-origin`. As a result, a `BroadcastChannel` opened in one widget instance reaches every other instance from that connector in the current conversation. One exception applies: a fixed `ui.domain` can widen that scope.